One low-power mini PC handles all the slicing for a 3D print farm. An agent on Claude Opus 5.6 prepares print jobs by running the slicer through bash commands, and whenever an order has eight parts, the machine bogs down because eight slicer processes start together.

The cause is parallel tool calling. Claude's latest models run independent tool calls simultaneously, and that includes bash commands, which can even bottleneck system performance. Slicing one part doesn't depend on slicing another, so the model launches them side by side.

A prompt can steer this behavior. To reduce parallel execution, the developer adds one instruction:

```text
Execute operations sequentially with brief pauses between each step to ensure stability.
```

The line asks Claude to run one command, pause briefly, and only then begin the next, which suits a machine that struggles under concurrent load.